The Claude Cookbook recipe "Working with charts, graphs, and slide decks", published March 3, 2024, gives a simple answer on how to load a typical slide deck into Claude: download the deck as a PDF and provide that PDF directly. Its Python example sends Twilio's Q4 2023 deck to `claude-sonnet-5-5` and gets back a fiscal 2023 revenue growth figure of 9%. The recipe also lists limits as of its writing: a request could include 100 pages in total across all documents, and multimodal PDFs can cause problems in embeddings for RAG (retrieval-augmented generation).